# What a thread retains when an automatic resume breaks off

Three things can survive a failed or abandoned automatic resume on a message thread (beta) in the Anthropic Go SDK: the call's container, and its `System` and `Tools` when that call was the one that created the thread. A container that the call itself started should not be carried into the retry as it stands. Reduce it to only its `Skills` when it has some, and otherwise clear it, through `thread.Params.Container`.